**Our agent loop relies on context editing. Will it carry over if we move to message threads?**

Almost none of it will. Message Threads (beta header `message-threads-2026-08-12`) on the Claude Messages API doesn't support context editing, apart from a single configuration: `clear_thinking_20251015` with `keep: "all"`. The exception depends on that setting, so `clear_thinking_20251015` with a different `keep` value falls outside it, as does every other context edit.

A thread is the server's short-lived, append-only copy of your conversation. If your loop needs another kind of context editing, send those requests without the `thread` field and include the full conversation. If the thread matters more, remove the unsupported edit.